# Making members switch, and enforcing it, with the Enterprise Admin Console

Getting users out of Claude Enterprise and into a console-managed Claude Desktop on 3P deployment (Claude Desktop on a third-party provider) takes two controls. Enforcing sign-in means taking the Claude Enterprise organization's ID out of `forceLoginOrgUUID`, the list of organizations allowed for sign-in in Claude Desktop, once the final group has migrated. Users who retain Claude Enterprise keep that ID. Making members of both organizations switch, without enforcing sign-in, is the job of the option called "Require this organization in Claude Desktop".